A nurse coming off a night shift has just finished setting up her new pocket computer at the kitchen table and wants to carry it on the bus without her laptop. She wonders whether it still needs the cable.

It does not. The m5-onboard skill, part of the cwc-makers plugin in Anthropic's claude-plugins-official repository, flashes firmware and apps onto M5Stack devices, and it says that once `m5-onboard go` finishes at the `DONE` banner the Cardputer-Adv is ready to use on its own. To turn it on, she slides the switch on the right edge of the device, and the same switch turns it off. When unplugged, the board runs from its internal LiPo battery, which is why the laptop can stay at home. Connecting USB-C charges that battery.